**Why a group rule in an Inference hooks server can match too much or stop matching**

A group-based verdict rule can cover people from an unexpected group, or it can cease to cover a group it used to match. Both outcomes follow from matching on names. Duplicated names are allowed, so one rule reaches all groups sharing that name, and a rename takes a group out of the rule's reach. This applies to AI security servers, the HTTPS services that Claude Enterprise organizations build to allow or deny Inference hooks requests. The value being matched is the `name` of each object in `actor.groups`.